A power cut took down the back-office computer at a bakery chain in the middle of an ingredient-ordering run. After the reboot, the agent's next job that needed the same saved notes would not start.

The interrupted run left debris. In a self-hosted Claude Managed Agents environment, `EnvironmentWorker` (Python, TypeScript or Go SDK) normally removes each memory store's directory during teardown. A worker killed before teardown leaves it under `/mnt/memory/`, and the worker refuses a work item when something already exists at the store's path. Remove the leftover directory before the next session that attaches that store. For a store named "User Preferences":

```bash
rm -rf /mnt/memory/user-preferences
```

Any unsynced edits in that directory are lost, while the store on Anthropic's side keeps what had synced. For planned stops, wire SIGTERM to cancellation, send it, and wait at least 30 s before a hard kill.